**Writing my first `anthropic_service_account` for CI. What should the block contain?** A federation rule will point at it, if that matters.

It matters. Anthropic's Terraform example sets a name, a description, and a lifecycle setting:

```hcl
resource "anthropic_service_account" "ci" {
  name        = "research-ci"
  description = "Deploys the research team's agents from CI."

  lifecycle {
    create_before_destroy = true
  }
}
```

The lifecycle block exists because of the rule. Renaming a service account replaces it, and the Claude API won't archive the old account while a federation rule still targets it. With `create_before_destroy = true`, the replacement is created before the old account is removed. The block leaves out the optional `organization_role` argument, so the account gets the default organization role, `developer`.